`/memory` is the Claude Code command for inspecting memory files. It shows where those files are located across user and project scopes and offers to open each one in your editor. The same command gives access to saved memories and to the auto memory toggle. It works as the detailed follow-up after `/context` has shown which memory files occupy the session's context window.